**Session status just after a run finishes**

When a dynamic workflow run (a multi-thread job started by the agent) finishes in Claude Managed Agents, which is in beta, the session normally doesn't go idle straight away. It usually keeps reporting `running`, because the agent still has a turn to take in response to the ending. Client code should allow for two departures from that pattern. The session may first go idle with `retries_exhausted` or `requires_action`. Alternatively, an interrupt or a reached budget may delay what triggers the agent's turn, which is the run's ending notice.